Evidence for a policy proposal in an NVIDIA OpenShell sandbox comes first from the denial itself, whose response body has eight fields to use: `layer`, `method`, `path`, `host`, `port`, `binary`, `rule_missing` and `detail`. The agent next retrieves the policy in force from `/v1/policy/current`. It turns to `/v1/denials` for recent denials when the body is incomplete. These are the first three steps of the workflow in the OpenShell Policy Advisor guide, v0.1.2.